Timing, coverage and exceptions are the three things Anthropic's corporate-legal plugin wants to know about a public company's rules on insider trading. For timing, Claude asks how open trading windows line up with earnings. For coverage, it asks if pre-clearance reaches all officers and directors or extends to a wider group. For exceptions, it asks how a blackout exception would be handled should one ever come up. These are the insider trading policy questions in the plugin's cold-start-interview skill.